**Ordinary file calls versus beta file features**

Ask one question before writing a Files API call with an Anthropic SDK: is the feature in beta? If it is, call the beta namespace and pass that feature's beta. If it isn't, the stable namespace is the right one. PHP developers write `$client->files`, Java and Rust developers write `client.files()`, C# and Go developers write `client.Files`, and Python, TypeScript and Ruby developers write `client.files`, as in this Python call:

```python
file_content = client.files.download(file_id)
```